**What does `aws_review` have to do with running Claude Opus 5.6 on Bedrock?**

`aws_review` is an example of an Amazon Bedrock data retention mode that retains prompts and responses, and Claude Opus 5.6 normally needs a mode of that kind. The model is one of Anthropic's Covered Models, which require 30-day data retention unless you qualify to use them with zero data retention.

The exception depends on a confirmation. Until Anthropic or AWS has confirmed that your account can use Claude Opus 5.6 with zero data retention, the model runs only in a retaining mode such as `aws_review`. To find out whether you qualify for zero data retention, ask your account team.